Every quarter, the owner of a small catering company copies figures out of a chat window, pastes them into a spreadsheet, retypes the totals as formulas and then builds slides for her business partner. She wants finished files instead of text to reformat.

Claude Cowork is the feature for this. Cowork, the part of the Claude Desktop app that takes on complex, multi-step tasks, can deliver professional outputs such as spreadsheets with working formulas and formatted presentations. It can also access local files directly, so she does not have to upload her sales records manually.

Cowork requires a paid plan (Pro, Max, Ultra, Team or Enterprise) and runs in Claude Desktop on macOS, Windows and Linux (beta). She connects the folder that holds her records and asks for a budget spreadsheet and a slide deck. File reads and writes are limited to the folders she connects.